**Q: I left `allowedDomains` as an empty list in my Anthropic Sandbox Runtime settings. I take it that blocks everything rather than allowing everything? And how does the filtering get enforced?**

That reading is correct: an empty `allowedDomains` list means no network access. Networking in Anthropic Sandbox Runtime (`srt`) is allow-only, so all access is denied by default and each domain must be explicitly allowed. For enforcement, traffic is routed through proxy servers running on the host. An HTTP proxy mediates HTTP/HTTPS, a SOCKS5 proxy mediates other TCP traffic, and these proxies apply your domain allowlists and denylists.